The Individual Contributor License Agreement (CLA), version 2.2, is a legal document kept as CLA.md in the anthropics/k12-teacher-skills repository on GitHub. It applies to the k12-teacher-skills project, which Anthropic, PBC owns and manages. Its stated job is to clarify the intellectual property license granted with Contributions from any person or entity. For that reason, Anthropic must have on file a signed CLA from each Contributor, showing that the Contributor agrees with the license terms.